**Making sure a streamed reply joins the thread**

For the Claude SDK's message thread helper to record a streamed response, the stream has to get as far as `message_stop`, so code should keep reading until it ends. Message threads are a beta feature of the Claude API that holds a conversation on the server between turns. In C#, reading is also what triggers the request in the first place. The method that opens the stream is `thread.SendStreaming(...)` in C#, `thread.SendStreaming(ctx, params)` in Go, `thread.sendStreaming(...)` in Java, `$thread->sendStream(...)` in PHP, and `thread.stream(...)` in Python, TypeScript and Ruby.